A cautious associate is asked to update the deposition outline structure in the litigation-legal plugin. He worries that a quick request will overwrite the saved setting before he sees what was there or what else it touches.

The `/litigation-legal:customize` skill, from Anthropic's claude-for-legal repository, sets an order for every edit. It tells Claude to:

1. Show the current value.
2. Ask for the new value.
3. Explain what changes downstream.
4. Confirm.
5. Write it to the config.

Because writing comes last, he sees the old value and the downstream effects before confirming. The skill also carries the guardrail "One change at a time," meaning Claude should not re-ask the whole setup interview. It closes with: "Done. Your next output will reflect the change. Anything else? You can run `/litigation-legal:customize` anytime."